**Getting a customer from your product to the approval page**

The browser can't be redirected until your back end holds a `request_uri`, and the request that returns it carries values that must be generated first. The order therefore runs from secrets to request to redirect. Your back end begins by making a `state` value and a PKCE code verifier. Next comes the pushed authorization request to `auth.claude.com`. Last, the browser is sent to `https://auth.claude.com/oauth/authorize` with `client_id` and the returned `request_uri`. All of this follows one click on the link button for Linked billing, a Claude Platform OAuth beta feature.